**A month-end job for an agent**

An agent built on Claude Managed Agents (beta) produces a summary file, and its owner wants that work repeated on the first day of each month. The need is recurrence: one agent, meaning one definition of model, system prompt, and tools, executed over and over on a calendar pattern. Cron schedules express that kind of pattern, and the Managed Agents feature that runs an agent on one is called scheduled deployments.